**Esc** or **Ctrl+C** cancels at Claude Code's auto mode classifier charge notice, the message saying "this session isn't eligible." The paused action doesn't run, and the current turn stops. Cancelling doesn't leave auto mode, so the notice comes back before the next action that needs a check. To stop using auto mode, first answer the notice and then change permission modes with `Shift+Tab`.